**Four mistaken beliefs about Claude model documentation, corrected**

*Belief: every Claude model document is titled "System Card."*
Most are, but two are not. The Claude Platform documentation page "Model cards" (https://platform.claude.com/docs/en/resources/overview) links 23 documents that describe Claude models in detail, of which 21 are system cards and 2 are model cards. The "Model Card" title belongs to the oldest entries: the Claude 2 Model Card for the Claude 2 models (https://www.anthropic.com/claude-2-model-card) and the Claude 3 Model Card for the Claude 3 models (https://www.anthropic.com/claude-3-model-card).

*Belief: all of the documents are on www.anthropic.com.*
That is true of 22 of the 23. The remaining one is a PDF served from www-cdn.anthropic.com.

*Belief: the words in a URL follow the order of the title.*
Claude Sonnet 3.7 is the counterexample. Its document is titled Claude Sonnet 3.7 System Card and holds the model's performance and safety details, yet the address puts the version before the family name, as "claude-3-7-sonnet": https://www.anthropic.com/claude-3-7-sonnet-system-card.

*Belief: a document either covers exactly one model or covers everything that begins with the same digit.*
The Claude 4 System Card (https://www.anthropic.com/claude-4-system-card) documents the Claude 4 models together as a group, so it is not a single-model document. It is also not the place for Claude Opus 4.1, which has a separate Claude Opus 4.1 System Card at https://www.anthropic.com/claude-opus-4-1-system-card. Someone reading about both Claude 4 and Claude Opus 4.1 needs both documents.